**Which Tinysend skill handles drafts, sending and subscribers**

A person using Claude may ask about their tinysend newsletters: how an issue did, for example. They may also want to edit a draft, send an issue, start a new newsletter, or import, add or remove subscribers. In the Tinysend plugin for Claude, a single skill covers that whole range of work and is meant for questions about the person's newsletters. That skill is `tinysend-newsletters`.